Three Claude Code helpers are building a mobile checkout flow for Daniel, and he has been relaying every correction through the main session. That detour isn't needed. In Claude Code's agent teams (experimental, enabled with `CLAUDE_CODE_EXPERIMENTAL_AGENT_TEAMS=1`), a lead session coordinates teammates, and every teammate is a full, independent Claude Code session that he can message directly to add instructions, ask follow-up questions, or redirect it.

How he reaches one depends on the display mode:

- **Split-pane mode**, where each teammate has its own pane (requires tmux or iTerm2): he switches to that teammate's pane.
- **In-process mode**, where all teammates share the main terminal: he picks one with the up and down arrow keys in the agent panel, presses Enter to view it, and types.

In in-process mode, `x` stops the selected teammate and Ctrl+T toggles the task list.